# Comparison: What Claude Code 2.1.277 Reads, and With What

Several entries in release 2.1.277 of Claude Code changed how information reaches Claude. The table sets each new behavior beside what it displaced and the condition attached to it.

| Information | Behavior in 2.1.277 | What it displaced | Condition |
|---|---|---|---|
| Background task output | Claude opens the output file with Read | The deprecated TaskOutput tool, now removed | None stated |
| claude.ai artifact links | Read with the Artifact tool | WebFetch | The Artifact tool is available |
| Project instructions | AGENTS.md is read | It stands in for CLAUDE.md | The project has no CLAUDE.md |
| First turn of a session | Starts without waiting | A wait on the per-directory CLAUDE.md lookup | SDK and headless (`-p`) use |

Removing TaskOutput had a side effect on configuration: neither the `taskOutputMaxChars` setting nor `TASK_MAX_OUTPUT_LENGTH` does anything now. The AGENTS.md behavior, by contrast, is adjustable, and its control sits in `/config` under "Project instructions".

Results from subagents, the secondary agents that report to the main agent, changed in presentation. They arrive under a header marking them as subagent output, with the result indented, so that nothing written in them can pass as the session's own instructions.

Headless runs lost a request as well as a wait. A `claude -p` run launched outside an SDK or IDE no longer makes the background Haiku auto-title request.